**Q: We run Claude on Google Cloud's Agent Platform through the Enterprise Admin Console. Which variables in our managed settings would make Claude Code drop the in-app sign-in?**

There are four: `GOOGLE_APPLICATION_CREDENTIALS`, `GCE_METADATA_HOST`, `GCE_METADATA_IP`, and `METADATA_SERVER_DETECTION` when its value is `assume-present`. If the computer's managed settings set any of them while the console's **Vertex AI base URL** is empty or is Google's own service address, Claude Code doesn't use or offer the in-app sign-in on that computer. It signs requests with the computer's credentials instead.

Any other base URL changes the outcome. `METADATA_SERVER_DETECTION` then doesn't stop the in-app sign-in, while the other three variables count as cloud credentials that keep Claude Code from using your console connection at all.